**Legacy Usage and Cost API migration: what carries over**

The legacy Usage and Cost API (`/v1/organizations/usage_report/messages` and `/v1/organizations/cost_report`) shares much with the beta Usage and Cost Analytics API. The credential, the `anthropic-version` header, `starting_at` and `ending_at`, the `[]` suffix on array parameters, pagination field names, token and cost field names, and usage bucket widths (`1m`, `1h`, `1d`) all carry over. Every request now adds `anthropic-beta: analytics-usage-cost-2026-08-24`. Data typically refreshes within 4 hours and can take up to 24, whereas legacy usage typically appears within about 30 minutes and legacy cost is daily.